**What does the Claude Code sandbox actually restrict, and can I treat it as full isolation?**

Running `/sandbox` in a session turns on an operating-system-level limit on the filesystem and network access of Claude's shell commands. It works on macOS, Linux and WSL2. It also picks up permission rules you've already written, namely your `Read` deny rules and your `WebFetch(domain:...)` rules.

Don't treat it as full isolation, because the sandbox isn't a security boundary. When the goal is to restrict what Claude Code itself can reach, run Claude Code inside a container or a virtual machine. Be aware too that, by default, Claude can ask to retry a blocked command outside the sandbox.